**Q: Our Claude Approvals policy file is valid and merged, yet a PR into our `release` branch gets no check. Is that a bug?**

It may be expected behavior. Claude Approvals is the GitHub check that reports who still has to approve a pull request, and its policy runs either in observe mode or enforced. With the policy in observe mode, a pull request that targets a branch other than the default branch gets no check. The exception is a pull request that changes a policy file or a classifier file.

An enforced policy has a different case that can leave the check missing: no rule covers any of the files that the pull request changes. Find out which mode your policy uses, then look at the target branch or compare the changed files with the paths your rules cover.